Replacing the last result is a step in ending an async tool call early on the Claude Messages API (an async call is a tool call answered with `status: "running"` and finished later). It applies when no response from Claude comes after the call's last result in `messages`. In that case the new `failed` result takes the place of the earlier block and is not added as a second one. One check comes first: if the block being overwritten is a progress update, meaning a running result that carries partial output, its output has to be copied into the `failed` result or it is lost.